**Q: Am I right that claude-md-improver shows each change, with a reason, before touching anything?**

Yes. For every proposed change, the claude-md-improver skill (CLAUDE.md Management plugin, anthropics/claude-plugins-official) tells Claude to show which CLAUDE.md file to update, the specific addition as a diff or quoted block, and a brief explanation of why it helps future sessions. The skill's example is headed `### Update: ./CLAUDE.md`, gives the reason "Build command was missing, causing confusion about how to run the project.", and shows this diff:

````diff
+ ## Quick Start
+
+ ```bash
+ npm install
+ npm run dev  # Start development server on port 3000
+ ```
````

After user approval, the skill tells Claude to apply the changes with the Edit tool and preserve the existing content structure.